**First week with the Anthropic Python SDK. What's the method for editing an existing user profile, and where does the ID go?**

Use `client.user_profiles.update()`. The profile's `uprof_` ID is the first argument, and the fields you want changed follow as keyword arguments:

```python
client = anthropic.Anthropic()

profile = client.user_profiles.update(
    profile_id,
    external_user_details={"account_status": "suspended"},
    metadata={"trial_cohort": ""},
)

print(profile)
```

Two things happen in this call. The end customer's `account_status`, which holds your own decision about the account, becomes `suspended`. The `trial_cohort` key disappears from `metadata`, because an empty string deletes a key. Fields you didn't pass keep their stored values. Run it with credentials for the organization that created the profile.